The `anthropic-beta` request header controls which field names the Claude API's telemetry destinations API (for managing the OTLP endpoints that receive OpenTelemetry spans) returns. A request with this value keeps working and gets the beta's names:

```
anthropic-beta: telemetry-destinations-2026-08-11
```

That includes requests from SDK and CLI versions released during the beta. Remove the header and the response uses the new names.